**Q: Building a spreadsheet for prompt caching costs on Claude Opus 5.5. What rates did Anthropic plug in when comparing cache durations?**

Anthropic's cache duration measurement priced Claude Opus 5.5 at these list prices, in USD per million tokens:

| Token type | Price |
| --- | --- |
| Input | $4 |
| Cache write, 5-minute duration | $5 |
| Cache write, 1-hour duration | $8 |
| Cache read | $0.20 |
| Output | $20 |

Cost was computed from the `usage` fields of each Messages API response at those rates, and you can do the same. A 1-hour write costs $3 more per million tokens than a 5-minute write. Keep these figures tied to Claude Opus 5.5, since the cache read price differs by model.